The SuperMe plugin's listing in the Claude marketplace shows six skills under the heading "What's included". A skill here is a named part of the plugin with a description of when to use it. The six are `ask-how-others-handle-this`, `choose-what-to-build`, `evaluate-metrics`, `fundraise`, `get-customers` and `hire-someone`.